Before recommending an AI vendor to her research colleagues, a procurement lead at a pharmaceutical firm asks a practical question: have established drug companies already put this tool to use? For Anthropic's life sciences offering, Claude for Life Sciences, Anthropic names some. In its Enterprise AI Transformation Guide for Life Sciences, the company describes Claude for Life Sciences as "trusted by organizations like Eli Lilly, AbbVie, and Sanofi to accelerate scientific discovery." The wording "organizations like" presents the three as examples rather than a complete list, and the stated purpose is accelerating scientific discovery. Her notes should record this as Anthropic's own claim. To follow up, the guide invites organizations to learn about Claude for Life Sciences and to contact Anthropic's Sales team to discuss use cases and implementation strategy.